A partner at a wealth management firm is reading about letting advisors reach Flourish client records through Claude. Her question is simple: what does the offering say keeps client information protected once an AI model is involved?

The Flourish Financial listing in the Claude marketplace answers in one sentence about the Flourish MCP Server, the connector between Flourish and Claude: "Permission-based access ensures that client information is protected while giving firms the power of AI-driven discovery." Permission-based access is therefore the named safeguard, and the listing presents it alongside the benefit to firms of exploring their data with AI. The statement is the listing's own claim. It also describes the server as letting financial advisors explore client data "securely," without spelling out how the permissions are configured.